An eval meant to show whether a model can retrieve information or use tools needs subjects that recall cannot handle by itself, which means obscure or synthetic ones. Real, named entities pose a risk here: the model may already hold the answer in its parametric memory and skip the intended work. Cases with this weakness are described as answerable from memory.